Running shell commands, reading, writing and editing sandbox files, matching file patterns, searching text with regex, fetching URLs and searching the web are built-in abilities that Claude Managed Agents offers in beta. No model has them under any other status: the beta label covers all models alike. The tools behind these abilities are named `bash`, `read`, `write`, `edit`, `glob`, `grep`, `web_fetch` and `web_search` (the last two are missing on Amazon Bedrock), and together they are called the agent toolset.